Workload Identity Federation is one of the authentication options for the Claude API that a user of the Anthropic TypeScript SDK (`@anthropic-ai/sdk`) can look into. It is named alongside API keys, the method seen in the SDK's basic usage, where the client reads a key from the `ANTHROPIC_API_KEY` environment variable by default. The Authentication guide for Claude Platform is the place that describes the available options, Workload Identity Federation among them.